Three different Google Cloud refusals hit a ski-resort booking team in one week, so its lead drafts a runbook. The team is applying the Terraform file from the Claude Console that creates a Cloud Storage bucket for customer-owned storage in Enterprise Frontier Safeguards (beta), which holds a workspace's Sealed Safety Data.

Each refusal has its own remedy, and each ends in another `terraform apply`:

- **A new project refuses a grant or the bucket.** Wait 10 minutes, then apply again.
- **A grant to an Anthropic account or to Cloud Storage is refused.** Allow the accounts, then apply again.
- **An organization policy refuses the key or the bucket.** Check your other policies, then apply again.

For a failure that has no known fix of its own, rerun the apply from the same folder with the same values. After a successful apply, wait 10 minutes before clicking **Test setup**.